**Turning thinking off on the Claude API**

Thinking is the reasoning that a Claude model writes before or between its visible outputs, and those tokens take time to generate. Among the ways to cut latency on the Claude API, turning thinking off is the steepest capability trade. With the thinking tokens removed the task usually finishes sooner, but a large share of answer quality can go with them.

The option is not available everywhere. Some models accept a setting that disables thinking, or one that disables only up-front thinking (the thinking that comes before the first output), and they accept it at some effort levels. Other models reject such a setting. Effort is the setting that governs how many tokens the model spends, so support is a question about a pairing: this model, at this effort level.

Removing thinking tokens does not guarantee that the total shrinks by the same amount. Some models respond by moving their reasoning into the visible reply, so a measurement that counts only the vanished thinking tokens can overstate the gain. Output tokens belong in the comparison next to the seconds.

The narrower setting, up-front thinking off, serves a narrower goal: time to first visible output. It helps only in workloads where replies would otherwise open with a long think. Where replies already begin quickly, there is nothing for it to remove. It can also lower quality, so it needs the same check on an eval, the developer's set of graded test tasks, as the full setting does.